**Briefing: Skills Behind the Zoom Plugin's High-Volume Meeting Platform**

*What is this use case?* It is a design guide within the Zoom plugin, a partner-built Claude plugin found in Anthropic's knowledge-work-plugins GitHub repository. Its subject is a distributed system that creates many Zoom meetings while keeping their state accurate through retries, webhook delay and partial outages.

*Which skill leads?* The rest-api skill is named as primary. The Zoom REST API appears in the command path, where an API Gateway passes work to a Command Service. That service also uses an Idempotency Store, a Token Broker and an Outbox / Queue.

*Which skill covers events?* The webhooks skill. Webhook ingress is a separate part of the architecture, alongside the command path and the recovery path.

*Which skill covers authentication?* The oauth skill is listed for auth and the token broker. The token broker also figures in one of the pattern's concrete fallbacks. When there is contention over refreshing a token, one token broker does the refresh while holding a distributed lock, meaning a lock that is shared among separate processes or machines.

*Where is the deeper detail?* The use case points to `distributed-meeting-fallback-architecture.md` as its deep implementation reference. Relative to the use-case file, which lives in `skills/general/use-cases/`, the four linked paths are:

- `../../rest-api/SKILL.md`
- `../../webhooks/SKILL.md`
- `../../oauth/SKILL.md`
- `../references/distributed-meeting-fallback-architecture.md`